**We pinned our SDK months ago and it works. Is upgrading really necessary just to set a policy on a custom tool?**

Yes, upgrade first. Older tool runners and environment workers for Claude Managed Agents (beta) can run custom tool calls that were denied, so a `permission_policy` on the tool may not stop anything while you stay on an old release. Move to the latest SDK version, then add the policy.

The tool runners in Python SDK 2.16.0, TypeScript SDK 1.16.0, Go SDK 2.17.0 and later versions act on each call's permission outcome for you, and environment workers in those versions do the same. One job stays with your application after the upgrade: sending the confirmation for any call whose outcome is `ask`.